`prompt-audit` is a subcommand of the `claude-api` skill, added in Claude Code version 2.1.221. It audits two kinds of text, prompts and tool descriptions, and what it looks for in them is patterns that were written for older models.